Who does what? A team lead at a moving company is filling in a rollout board. She wants the developers of a crew-scheduling tool to use the `ant` CLI against a self-hosted Claude Managed Agents server, each under a personal identity.

Terminal login through the identity provider takes four steps, split evenly.

The administrator handles two:

1. Register a native ("public") application in the identity provider.
2. Add `login_client_id` and `login_scopes` to the issuer entry (the provider's block under `auth.issuers` in the settings file), then restart the servers.

Each developer handles the other two:

3. Run `./cma-server-admin login https://cma.example.com` from the top of the extracted archive.
4. Run `export ANTHROPIC_BASE_URL=https://cma.example.com` in a terminal kept for the server.

The fourth step can't be skipped. Without the variable, `ant` can send requests and the secrets in them to `api.anthropic.com`.